The `wait` call in async tools on the Claude Messages API gets an ordinary `tool_result` from your application, with text that describes the state. In the next `user` message, results for the response's own calls come first, including `wait`. The late final results of earlier running calls follow. This Python code picks the text:

```python
if late_results:
    wait_answer = "A result arrived."
elif running:
    wait_answer = f"No news. The wait ended after {held_seconds} seconds."
else:
    wait_answer = "No call is running."
first_results.extend({"type": "tool_result", "tool_use_id": call.id, "content": wait_answer}
                     for call in calls if call.name == "wait")
content = [*first_results, *late_results]
```